For wealth management work, the Claude marketplace includes an MCP connector that lets people use an outside platform from within Claude. That platform is Nevis, whose own tagline calls it "the AI platform for wealth management." The phrase is the company's description of itself. Its connector exposes a set of named tools for clients, tasks, notes, comments and users.